**Architecture review question. We call Claude through Amazon Bedrock in one service, and another service passes results to an outside vendor's tool. Where does Anthropic's HIPAA readiness stop?**

Both pieces fall outside it. HIPAA readiness, Anthropic's arrangement for organizations that handle protected health information (PHI), does not cover partner-operated platforms: Amazon Bedrock and Claude Models on Google Cloud (Google managed). On those two, the cloud provider is the data processor, so refer to that platform's compliance documentation. Data processed by external tools or services connected to your application isn't covered either.

Watch the similar names. Claude Platform on AWS and Claude Models on Google Cloud (Anthropic managed) are different offerings, and HIPAA readiness does apply to the eligible features they support, subject to their own requirements and setup.